**Capping one person's Claude usage in Slack**

An admin who wants to cap a single heavy user's spending in Slack channels has no control for that in Claude Tag. A member's own seat limits come into play when that member has connected a Claude account and messages Claude in a one-to-one DM, because that usage bills to the seat. For channel work, the available controls are the spend limits set at the organization level and the channel level.